**List Academy Enrollments (beta Claude API)**

List Academy Enrollments is a `GET` endpoint in the beta Claude API:

```
GET /v1/organizations/academy/enrollments
```

It returns the Academy Enrollments belonging to the members of an organization. An Academy Enrollment pairs a single member with a single Claude Academy course and shows that member's progress in the course. The path has no ID placeholder, since the listing covers the organization's members rather than one named person.